# Tuning exercise: a test-repair coding agent on Claude Sonnet 5

This exercise tunes an agent that fixes failing tests in a build pipeline while a developer watches its messages. The agent runs on Claude Sonnet 5 at `medium` effort, and its prompt still carries a line written for an older setup: "After every 3 tool calls, summarize progress."

**Run 1: change effort.** The effort parameter balances intelligence against token spend, and on Claude Sonnet 5 it also influences tool calls. Repeat the task at `high` and at `xhigh`, and count the calls. Those two settings show substantially more tool usage in coding and in agentic search.

**Run 2: remove the scaffold.** Delete the forced-summary line and read the trace. Claude Sonnet 5 already gives the user regular, higher-quality updates across long agentic traces, so removing such scaffolding is worth a trial.

**Run 3: shape the updates if needed.** Suppose the messages omit file names that the developer wants to see. When the length or contents are not well calibrated, the remedy is an explicit description in the prompt plus examples:

```text
Each progress update should name the failing test, the file changed, and the current result, in two sentences at most.
Example: "test_parse_date failed on empty input. Edited parser.py, and the test now passes."
```

**Why explicit wording suits this agent.** Claude Sonnet 5 takes prompts literally, and the benefit of that literalism is precision. It generally performs better for API use cases with carefully tuned prompts, for structured extraction, and for pipelines that call for predictable behavior. An automated test-repair step is one such pipeline.